**How urgent the move to `v1beta1` is on GKE**

For self-hosted Claude Managed Agents sandboxes left on the Agent Sandbox `v1alpha1` API, urgency depends on what Google Kubernetes Engine (GKE) serves. Where both `v1alpha1` and `v1beta1` are served, sandboxes that haven't moved can break, so pause automatic upgrades and migrate right away. That situation covers 1.36.3-gke.1767000 or later but before 1.37.2-gke.1325000. Where GKE serves `v1alpha1`, the order is a hold on upgrades followed by the move, which applies to versions earlier than 1.36.3-gke.1767000.